"Wrapper method mismatch" is the first problem area in the "Unreal Common Issues" guide of the partner-built Zoom plugin in Anthropic's knowledge-work-plugins repository. The Zoom Meeting SDK for Unreal has two wrappers, one for C++ and one for Blueprint. The guide gives two checks. First, find out whether the method is available in the C++ wrapper, the Blueprint wrapper, or both. Second, validate the signatures of Blueprint nodes that may have been renamed or modified.